An operations lead at a manufacturer is drafting a complaint about a shortcoming that blocked his Model Context Protocol (MCP) rollout. His draft is two pages of what went wrong and stops there. He wants it to be useful to the people who collect enterprise needs for MCP.

The MCP Enterprise Interest Group is that audience. Its primary job is to find enterprise deployment requirements that the MCP protocol does not address today and turn them into problem statements and recommendations for the relevant Working Groups. It captures each requirement together with the enterprise opportunity it represents, not only the pain point, because closing these gaps is what unlocks broader enterprise adoption and value.

His draft therefore needs a second half, stating what his company could deploy or gain once the gap is closed.